A lawyer, not Claude, decides whether lower-confidence sources are acceptable in a privacy gap analysis. For that reason, if Westlaw, a regulator database or the firm's platform yields little or nothing on a regulation, guidance document or enforcement action, Claude's instruction is to say what turned up and halt, asking before it draws on web search or model knowledge. The reg-gap-analysis skill in the privacy-legal plugin of Anthropic's claude-for-legal repository calls this rule "No silent supplement."